# Questions and Answers on the Initiating-Coverage Chart Package

These answers concern Task 4 (Chart Generation) of the initiating-coverage skill in the equity-research plugin of Anthropic's financial-services repository.

**What does the analyst receive?**
A single zip file named `[Company]_Charts_[Date].zip`. It holds all 25-35 chart files, named like `chart_01_description.png`, along with `chart_index.txt`. The skill tells Claude to deliver no completion summary, separate chart list or other document.

**Which charts are marked mandatory?**
Four carry that label: revenue by product as a stacked area (chart_03), revenue by geography as a stacked bar (chart_04), the discounted cash flow (DCF) sensitivity as a 2-way heatmap (chart_28), and the valuation football field as horizontal bars (chart_32).

**Where do those four sit among the required charts?**
Charts 03 and 04 belong to Financial Performance, alongside 02, 10, 11, 12 and 14. Charts 28 and 32 belong to Valuation, which spans 28-34. The remaining required groups are Investment Summary (01), Company 101 (05-09, 15, 16), Competitive/Market (17, 18) and Scenario Analysis (13), for 25 in total.

**How does the set grow past 25?**
Ten optional charts, 19-27 and 35, cover topics such as customer acquisition, unit economics and product roadmap, and adding them gives a total of 26-35.

**Which charts need data from outside the earlier tasks?**
Two do. Historical stock prices, from Yahoo Finance, Bloomberg or a similar provider, feed chart 01, and historical valuation multiples feed chart 34.

**Are all the charts used in the final report?**
Yes. Task 5 (Report Assembly) embeds every one of the 25-35 charts to achieve visual density, aiming for about one chart per 200-300 words.